How a caller authenticates to Claude Models on Google Cloud (Google managed) depends on whether it goes through cURL or the Anthropic SDK. A cURL user first signs in to the gcloud CLI with `gcloud init` or `gcloud auth login`, since the token command draws on that login, and then obtains a token:

```bash
gcloud init
gcloud auth print-access-token
```

An SDK client takes another path. Its Google Cloud credentials are Application Default Credentials, and setting those up might require running `gcloud auth application-default login`.